A project manager at an insurance broker is sequencing a rollout of a data assistant in Slack, and the analysts want to begin with forecasting features.

Anthropic's data team would put those last. Its August 13, 2026 article on Claude Tag says the Slack deployment is mostly plumbing if the accuracy groundwork from its earlier post is done, but that order matters:

1. Permissions first.
2. Distribution second.
3. Telemetry from day one.
4. A knowledge index, meaning internal docs and incident feeds, as soon as the data path is stable. The warehouse answers what; these answer why.
5. Analytics skills last.

Skills are markdown instruction files Claude references. The team advises creating the data-access skill first, then letting real questions show which analyst skills (forecasting, cohorts, funnels) co-workers actually need.